A connector that runs locally, on the user's own computer, is what comes with the ToolUniverse plugin for Claude. The Claude marketplace listing marks this component "Runs on your computer" and associates it with Github.com in its "What's included" area. Anyone checking where a marketplace plugin's connector executes will find that, for ToolUniverse, the answer is the user's machine.